**A coworker told me to launch Claude Code with `--restricted`, but on my older laptop it just complains about an unknown option. I've checked my spelling three times. What am I doing wrong?**

Your spelling is probably fine, and the likely cause is the version on that laptop. Claude Code had no `--restricted` flag before v2.1.248. Releases older than that reject the flag itself with an unknown-option error, which matches what you're seeing. You need Claude Code v2.1.248 or later to use it.

Once you're on a version that supports the flag, keep one limit in mind: a session started with `--restricted` refuses to create cloud sessions, because they would run outside the restricted process and wouldn't enforce restricted mode.